Several employees ask a help desk manager whether someone really asked for a whole product's data to be wiped for everyone in their Claude organization. She has been forwarding the question from admin to admin without an answer.

The Claude Compliance API records this event as `org_product_data_deletion_requested`, which means that deletion of a product's data for all members of the organization was requested. A filtered call to the activities endpoint finds it:

```
GET /v1/compliance/activities?activity_types[]=org_product_data_deletion_requested
```

The required `product` field names the product whose data is to be deleted, and its value is either `"claude_duet"` or `"unspecified"`. The activity also includes the required `actor` object. It records the request for deletion, so she should report it to employees as a request rather than as a finished deletion.